**Q: Once a trial ends, which records must be kept under the clinical-trial-protocol skill, and how does a site know it can destroy them?**

Section 10.9 of Anthropic's clinical-trial-protocol skill (GitHub repository anthropics/healthcare) lists six categories to retain. The first is regulatory documents: the protocol, amendments, informed consent form (ICF) versions, institutional review board (IRB) approvals and FDA correspondence. The others are source documents such as medical records, lab reports and imaging, then electronic or paper case report forms (CRFs), monitoring reports, safety reports and the final study report.

After study closure, the records are archived according to the sponsor's procedures. Sites are notified when the records may be destroyed.